**A handover conversation about outbound calls from a self-hosted Claude Managed Agents server**

**New operator:** No agent ran overnight, but the server contacted the Claude API once a minute. Are we making model calls?

**Outgoing operator:** Those are credential checks. The Claude API is our inference provider, meaning the service that answers model calls, and in that setup the server confirms that its credential is valid at startup and every 60 seconds afterward. You can change the interval with `health.check_interval`. The checks run no inference, and they leave out the three `anthropic-managed-agents-*` headers that carry session, agent, and environment IDs on model calls.

**New operator:** I also see our Git host and two MCP servers.

**Outgoing operator:** We allowed those. The server reaches the Git hosts that we allow for the repositories that sessions use, and the MCP servers that we allow.

**New operator:** What about OAuth traffic?

**Outgoing operator:** It calls the OAuth authorization servers that we list for workload authorization grants. Token endpoints have an extra condition. The endpoints that refresh `mcp_oauth` vault credentials, and the endpoints that those authorization servers name, are reached only on hosts in `mcp.allowed_hostnames`.

**New operator:** We plan to add single sign-on and a secret manager. What changes?

**Outgoing operator:** The server will connect to the identity providers that we list for single sign-on. For the secret manager, or a key management service, expect two things: the service itself, and the services that issue the server's credential for it. An OpenTelemetry collector works the same way, in that the server contacts one only if we configure it. Any other service that we configure the server to call becomes a destination too.